**The folder nobody wants to open**

Felipe, an executive assistant helping with audit preparation, has two folders. One holds neatly titled policies. The other, named "to be organized", is full of random scans and downloads, and he planned to leave it out until he had time to work out what each file was.

With Claude Cowork in the Claude desktop app, the messy folder is exactly where to start. Claude can make sense of poorly named files from their content, so a name like "scan0042.pdf" is no obstacle.

Felipe gives Claude access to the "to be organized" folder and does not limit it to the polished files. He includes the audit scope or control framework in his prompt, and Claude categorizes the scans and downloads against it, renames them to match, and flags gaps in the documentation.